**`depth` when listing memories**

`depth` controls how far a memory listing goes below `path_prefix`, the directory being listed in a Claude Managed Agents memory store. Memory stores are a beta feature for text documents that persist across sessions. Omitting `depth` or passing `0` lists the whole subtree. Passing `1` lists only the immediate children. Any other value returns a `400` error. The parameter belongs to `GET /v1/memory_stores/{memory_store_id}/memories`.